A help-desk bot for an IT department shows duplicated questions in its transcripts. The code appends each employee message to the log before calling the API, so a failed call followed by a retry adds it twice.

The bot manages message threads itself. This Claude Messages API beta (`message-threads-2026-08-12`) keeps the conversation on the server briefly, and your own history is what gets replayed when a thread can't be continued. Record a turn only after it succeeds. In Python, once `reply` is back and isn't a refusal:

```python
history.extend(new_messages)
history.append({"role": "assistant", "content": reply.content})
previous_id = reply.id
```

The new messages go in first, followed by the assistant's content. The stored `reply.id` becomes `previous_message_id` in the next request's `thread={"type": "continue", "previous_message_id": previous_id}`. A call that raises leaves the history untouched, so a retry or replay sends each message once.